A summary of an uploaded file comes from a single user turn that names the file and then states the request. The content array starts with a `document` block carrying the Claude Files API ID and continues with the text instruction. The Anthropic PHP SDK (0.43.0 or later, no beta header) sends that turn to `claude-opus-5-6` through `$client->messages->create()`:

```php
$content = [
    ['type' => 'document', 'source' => ['type' => 'file', 'fileID' => $file->id]],
    ['type' => 'text', 'text' => 'Summarize this document.'],
];

$message = $client->messages->create(
    model: 'claude-opus-5-6',
    maxTokens: 1024,
    messages: [['role' => 'user', 'content' => $content]],
);
```

`$file` comes from an earlier `$client->files->upload()` call; an expired file makes the request fail.